A founder selling an automated bookkeeping agent priced his plans on a simple guess: a 20-step reconciliation should cost twice as much as a 10-step one. His Claude API bill shows long jobs costing far more than that.

The guess assumes every turn costs the same. In an agentic task, each turn resends the whole conversation so far, including the system prompt, the tool definitions and all prior turns. More turns mean more requests, and each later request is larger. Task cost therefore grows with roughly the square of the turn count, so doubling the turns points toward about four times the cost.

He rebuilds his estimate on that curve and turns on prompt caching, which bills already cached content at the model's cache-read rate. He also compares options by cost per completed task, since a higher-priced model can be cheaper if it finishes in fewer turns.